**`/voice` and unsupported languages**

`/voice`, the command that enables voice dictation in Claude Code, shows a warning on enable when the `language` setting is not among the 20 supported dictation languages. Dictation then falls back to English. The fallback covers only speech transcription. Claude's text responses, which the same `language` setting controls, are not affected by it.